**Q: We run Claude Desktop on 3P and bill our work to clients. Is there any way to tell which client our Claude spending belongs to?**

Yes, with usage tags, a beta feature of Claude Desktop on 3P. A tag is a label that an administrator defines and users fill in, so the organization can see what work costs. In your case, define a `client` tag. Users fill it in on a project and, if you allow it, on a single chat or session. Your collector then receives the value along with the usage of that work. You can also have the value sent to your model provider in a request header. Tags require Claude Desktop 18.57950.1 or later, while tags on chats and sessions, and the header, need 19.28495.1 or later.